Someone who belongs to more than one Anthropic organization is asked to choose one after opening your platform's enrollment link and logging in. Login uses an Anthropic account, which can be created on the spot by a customer who has none for claude.ai or the Claude Console. The session they start is independent of their sessions on those two sites. All of this happens at `portal.anthropic.com`, the Verification Portal, where organizations apply to Anthropic programs.